**I assumed tool-result clearing would solve all my agent's context problems. Long reasoning, chatty users, remembering things next week. Does it cover those?**

It covers none of those three. The Claude API's `clear_tool_uses_20250919` edit (beta `context-management-2025-06-27`) only acts on tool results. It leaves the agent's own reasoning and user messages alone, and it gives no persistence across sessions. Compaction, which summarizes the conversation, fits dialogue and reasoning that can't be re-fetched, and the memory tool handles cross-session storage.

What clearing does give you is a bounded context window at no inference cost. For a tool-heavy agent, that avoids being cut off at the hard context limit. It also avoids context rot, the decline in recall accuracy that comes as more tokens pile up in the window.